`renderKPI(elementId, value, previousValue, format = 'number')` is a JavaScript function in the build-dashboard skill of Anthropic's data plugin (knowledge-work-plugins repository). It fills a KPI card, a dashboard tile for one headline number, by setting the element's text to `formatValue(value, format)`, the skill's number-formatting helper. It then calculates the percentage change against the previous value, but only when `previousValue` exists and is not zero; otherwise the change element is left untouched.

```javascript
el.textContent = formatValue(value, format);

if (previousValue && previousValue !== 0) {
    const pctChange = ((value - previousValue) / previousValue) * 100;
```